**Q: I'm new to analytics and I track a metric over time. How is Claude supposed to spot unusual values in it when I use the Data Analyst plugin?**

The statistical-analysis skill in Anthropic's Data Analyst plugin lays out four steps for time series anomaly detection. First, compute an expected value, using either a moving average or the same period last year. Second, compute how far the actual value deviates from that expectation. Third, flag deviations beyond a threshold, typically 2-3 standard deviations of the residuals, which are those deviations from the expected value. Fourth, distinguish between two kinds of finding: a point anomaly is a single unusual value, while a change point is a sustained shift.